The linking flow for monthly API credits connects a Claude Console organization to a Claude Max, Ultra, or Team plan so that the organization receives the plan's credits. Two tips apply to it. Sign in to the Claude Console with the same email you use on claude.ai, and if errors appear while linking, try again in a few hours.